Maya is prototyping a recipe-scaling tool in a scratch folder with a Python agent, and her approval code fires every time Claude changes a line. She trusts the edits and wants to iterate faster.

The Claude Agent SDK's `acceptEdits` permission mode fits this case. It auto-approves file operations, so Claude edits code without prompting. It is meant for situations where you trust Claude's edits, such as prototyping or work in an isolated directory.

```python
from claude_agent_sdk import ClaudeAgentOptions

options = ClaudeAgentOptions(permission_mode="acceptEdits")
```

Maya passes `options` to `query()`. In TypeScript the option is `permissionMode: "acceptEdits"`. The mode does not approve everything. Other tools, including Bash commands that aren't filesystem operations, still require normal permissions, so her approval code has to keep handling those calls.